On Google Cloud, the linked cloud account is a project: one that your organization has proved it administers, so that the Anthropic programs it's approved for can apply there. A project link covers Claude Models on Google Cloud in both of its variants, the one labeled Anthropic managed and the one labeled Google managed. Coverage has a limit, since a link can't make a program work on a platform that doesn't offer that program.